A career changer keeps asking for explanations of a codebase and receives overviews that repeat what she already knows. A playground (a self-contained interactive HTML file with a copyable prompt) built from the concept-map template of the playground skill, in the Playground plugin of Anthropic's anthropics/claude-plugins-official repository, generates a targeted learning request shaped by her knowledge markings on each concept node. The template's model reads:

> "I'm learning [CODEBASE/DOMAIN]. I already understand: [know nodes]. I'm fuzzy on: [fuzzy nodes]. I have no idea about: [unknown nodes]. Here are the relationships I want to understand: [edge list in natural language]. Please explain the fuzzy and unknown concepts, focusing on these relationships. Build on what I already know. Use concrete code references."

She marks nodes, draws edges and copies the result into Claude.